Projects and Skills both give Claude more context, but projects store knowledge while Skills perform tasks. A project holds reference materials, such as specs, meeting notes, and research documents, and Claude draws on them across every conversation within that project. A Skill encodes how to execute a task: the specific steps, the order of operations, and the methodology. Skills are the better fit for repeatable workflows that Claude should run consistently.